Users of Claude Desktop on 3P may still see approval prompts for a plugin MCP server that Claude Code runs, even after an administrator has permitted the tool. Prompts remain in Code, on devices whose own Claude Code settings replace the plugin server lists, and wherever a wildcard `ask` or `blocked` takes priority. The prompt disappears only in the Claude tab in Manual mode. The permission reaches that name across all plugins from `allowedPluginMarketplaces`, at every address `allowedPluginMcpServers` admits. This is how `allow` behaves in `orgPluginSettings`.